Windsor.ai prices its Claude plugin by the number of data sources. Its Claude marketplace listing describes a free-forever plan for 1 data source, with no credit card required. Using more sources needs a paid plan, and paid plans start from $19/month (billed annually) for 3 sources. A data source here is a connected platform such as Google Ads, Instagram or Shopify.